# Worked example: a Claude Messages API call with cURL and an API key

This example sends one question to `claude-opus-5-6` through the Messages API and reads the reply. First place the key in the current shell session:

```bash
export ANTHROPIC_API_KEY="sk-ant-..."
```

The Anthropic SDK and the `ant` CLI would read that variable on their own. With cURL you pass it in the `x-api-key` header of a `POST` request, alongside a content type and an API version:

```bash
curl https://api.anthropic.com/v1/messages \
  -H "content-type: application/json" \
  -H "x-api-key: $ANTHROPIC_API_KEY" \
  -H "anthropic-version: 2026-10-21" \
  -d '{
    "model": "claude-opus-5-6",
    "max_tokens": 1000,
    "messages": [
      {"role": "user", "content": "What should I search for to find the latest developments in renewable energy?"}
    ]
  }'
```

A sample response, with the text shortened:

```json
{
  "model": "claude-opus-5-6",
  "id": "msg_013mHbppMPd2PrVJzGMZPt2D",
  "type": "message",
  "role": "assistant",
  "content": [
    {"type": "text", "text": "Here are some effective search strategies..."}
  ],
  "stop_reason": "end_turn",
  "stop_sequence": null,
  "stop_details": null,
  "usage": {"input_tokens": 21, "output_tokens": 305}
}
```

The top level identifies the model and the message, and marks the object as a `message` whose role is `assistant`. In this run `stop_reason` is `"end_turn"`, while `stop_sequence` and `stop_details` are both `null`. The `usage` object reports 21 input tokens and 305 output tokens.

Note the asymmetry in `content`. This request supplied a plain string, but the response holds an array of blocks. The answer sits in the `text` field of a block whose `type` is `"text"`.